A consultant helping a regional bakery chain finds email templates, meeting notes, a competitor analysis and an archived flyer, but no approved brand book. He wants to know how much each kind of material will count.

In the discover-brand skill of Tribe AI's Brand Voice plugin for Claude Cowork, every document's score is multiplied by a trust weight for its category. When no AUTHORITATIVE (official, approved) sources are found, and only then, adaptive scoring replaces the default weights. OPERATIONAL material such as templates rises from 0.8 to 0.9. CONVERSATIONAL material such as meeting notes with customer-facing language rises from 0.6 to 0.85, the largest jump. CONTEXTUAL background such as competitor analysis goes from 0.3 to 0.4, and STALE, outdated content goes from 0.1 to 0.2. AUTHORITATIVE stays at 1.0, though none exists in this case. Had the chain owned an approved brand book, the defaults would apply.